Weather queries at an observatory go to an aging internal server that now and then never replies. The developer's draft worker also reconnects for every request, hoping a fresh link will help.

A self-hosted sandbox worker serving wrapped Model Context Protocol (MCP) tools for Claude Managed Agents (beta) should connect once, at startup, and keep that single MCP session open for as long as it runs. The silence is handled with a read timeout. In Python, with `mcp>=1.24`:

```python
async with (
    streamable_http_client(MCP_SERVER_URL) as (read, write, _),
    ClientSession(
        read, write, read_timeout_seconds=timedelta(seconds=60)
    ) as mcp_session,
    AsyncAnthropic(auth_token=environment_key) as client,
):
```

The worker runs inside this block, so the session lasts as long as it does. `environment_key` holds the environment key the worker authenticates with. With `read_timeout_seconds` set, a hung weather query comes back as an error result instead of stalling.